**Drafting an intake form for customers who hold their own bucket**

Two fields on such a form apply to every customer: a new bucket name and its region. The remaining fields branch. Someone on Google Cloud Storage fills in a project number and a project ID, while someone on Amazon S3 fills in an AWS account ID. The completed form gives you the bucket details that Enterprise Frontier Safeguards (EFS) on Claude Platform lists as a prerequisite for connecting the customer's bucket.